**Why is Claude Code asking me before it runs `/security-review`? And a skill's git command just stopped in my bare-repo worktree.**

Both behaviors come from one change in Claude Code 2.1.323. First, `/security-review` now asks before Claude runs it. Second, the inline git commands in skills now stop in bare-repository worktrees and similar folders until you allow them.

The change is stated for sessions outside auto mode and bypass mode. So in an ordinary session, the prompt before `/security-review` is expected, and the skill's git command in your bare-repository worktree is held until you allow it.